The file-based SEP workflow defined in SEP-1850 (accepted 2025-11-28) was designed to fix shortcomings of the older issue-based process for Model Context Protocol (MCP) proposals. It keeps every SEP in version control next to the specification itself and brings in Git's built-in review tooling, history and searchability. All discussion surfaces in the pull request thread. PR labels are used together with the status recorded in the SEP file, which makes proposals easier to discover.